Hana maintains a recipe-planning app, and users keep asking for a feature that suggests meals in conversation. She writes code every day but has never built anything on a language model, and she wants training meant for builders like her. The Claude Academy course "Claude on Google Cloud" is aimed at developers who want to add AI features to their apps, which describes her position exactly. It teaches working with Anthropic models through Google Cloud's Agent Platform. Before enrolling, Hana should confirm that she is proficient in Python, has basic knowledge of handling JSON data, and has both a Google Cloud account with Agent Platform access and a Claude API key.